The Lusha plugin for Claude supports account research by mapping the decision makers and the buying committee at target accounts. It also offers lookalike prospecting, which finds companies and contacts similar to customers the user has already won. Lusha presents both capabilities in its Claude marketplace listing, the first under the heading "Account research and buying groups."